**I'm building on Claude Platform on AWS and planned to pick one Claude model, hardcode it, and never touch it again. Will it stay available forever?**

Don't plan on that. Anthropic retires older Claude models on a regular basis as safer and more capable ones launch. It publishes every API deprecation together with recommended replacements on its model deprecations page:

https://platform.claude.com/docs/en/about-claude/model-deprecations

Check that list to see whether the model you call is deprecated and what Anthropic suggests moving to. Claude Platform on AWS typically offers same-day access to new models and features, subject to its feature limitations. If your workload runs under Zero Data Retention (ZDR), confirm that the arrangement applies to the replacement: Covered Models such as Claude Opus 5.6 require 30-day retention unless your organization qualifies to use them under ZDR.